A developer at a farm-equipment dealer wants to run the company's parts-lookup agents on a server that her team operates, but she can't find a way to get started. The product she's after is self-hosted Claude Managed Agents, and access to it has to be requested. The request goes through a person: she contacts her Anthropic account team.

She may not need to ask at all. If she belongs to a Claude Console organization that already has access, perhaps one a colleague arranged for another project, she signs in to the Claude Console at https://platform.claude.com, switches to that organization, and reloads the page on self-hosted Managed Agents that she was trying to read. Signing in is only half of that route, since the access belongs to the organization and she has to switch to the right one.